**Merge organizations** in claude.ai is the linking step in a three-step setup for a sandbox that tests every Compliance API endpoint:

1. Ask an Anthropic representative to set up a Claude Enterprise sandbox organization.
2. Create a Claude Console organization at `platform.claude.com`, using the same email address.
3. Sign in as the primary owner of the Claude Enterprise organization, open the Organization and access page under **Organization settings** in claude.ai, and use **Merge organizations** to link both under a shared parent.